**Q: We're about to roll out the Claude apps gateway and want to hit it with heavy traffic first. Can we do that without every request actually going to the model provider?**

Yes, through `load_test_mode`. Claude Code 2.1.283 (September 25, 2026) added this opt-in block to the Claude apps gateway config so that a deployment can be load tested.

With the block in use, the gateway still builds and signs each request, but it does not send the request upstream. Clients get a canned reply in place of a model's answer. The test therefore exercises the gateway's own request building and signing, and the replies tell you nothing about model output. Because `load_test_mode` is opt-in, it has no effect unless you add it to the gateway config.